**No runners deployed** and **Healthy** are statuses that the claude.ai **Cloud environments** admin page shows for a Claude Code self-hosted environment. The status moves from the first to the second within a few seconds of a runner starting, a runner being the process on your host that executes sessions. To see the runner itself, open the environment's **Activity** tab and select the **Runners** view. Self-hosted environments are in public beta, limited to Team and Enterprise plans.